**Planning a migration around the right retirement date**

A team scheduling its move off Claude Opus 4.5 on Amazon Bedrock shouldn't assume that the Claude API retirement date applies. Bedrock is operated by a partner, and partners choose their own lifecycle dates for Claude models, so the two schedules may not match. The current retirement date for Claude Opus 4.5, or for any other model on Bedrock, is published on Amazon Bedrock's model lifecycle page.